**Q: My understanding was that once I send Claude a list of tools, it has to call one of them unless I opt out. Is that right?**

No, it works the other way around. The default behavior in Claude tool use is `auto`, which lets Claude decide for itself whether to use a tool. The parameter that governs this is `tool_choice`, and you can state the default explicitly in a `client.messages.create` call with the Anthropic Python SDK:

```python
tool_choice={"type": "auto"}
```

Under `auto`, the reply may be plain text with no tool call. Requiring a tool call is the opt-in behavior, through the types `any` (some provided tool) or `tool` (one particular tool). Claude Haiku 5.5 accepts those forced types; Claude Opus 5.5, Claude Sonnet 5.5 and Claude Fable 5.1 return a 400 error for them.